Transactions with no cost basis data and transactions left unclassified both get counted when Claude follows the tres-report-analyzer playbook in the TRES Finance plugin for Claude Code. The same raw_data pass yields the number of transactions, the dates they span, the biggest one in fiat, and realized gains set against realized losses. Alongside raw_data sit the Summary Per Year, Summary Per Asset and Summary per Tx Activity tabs, the last grouped by classification (trade, transfer, fee). Together they form TRES Finance's Realized Gains & Losses report, coded `EXTENDED_RAW_TRANSACTIONS`.